Dana writes grant applications and keeps months of drafts, funder guidelines and long chats in Claude. After hearing that her employer's plan is changing, she starts copying conversations into a word processor and downloading her files one by one, afraid that they will vanish.

The copying is unnecessary. Her organization is on Claude Enterprise, where Anthropic is retiring the Standard and Premium seat types and replacing them with a single Claude Enterprise seat. The migration preserves all data: conversations, projects, memories and uploaded files. The organization stays the same, no new one is created, and user accounts remain.

Dana should still expect a disruption, since users may be unable to reach Claude while Anthropic carries out the migration. Once it is complete, she logs out and logs back in, as all employees should, and her history and projects will be there.